`last_sync_ended_at` is a read-only RFC 3339 string on the `anthropic_beta_plugin_marketplace` data source of the Anthropic Terraform provider. It records when the most recent synchronization attempt to finish did so, whatever the outcome of that attempt. For a repository plugin marketplace on which no synchronization has run yet, it holds the time the marketplace was created. It is null for a plugin marketplace that is not synchronized from a repository.

```hcl
data "anthropic_beta_plugin_marketplace" "example" {
  marketplace_id = "marketplace_..."
}

output "sync_ended" {
  value = data.anthropic_beta_plugin_marketplace.example.last_sync_ended_at
}
```